**Worked example: validating `POST /Observation`**

The `fhir-developer-skill` in Anthropic's anthropics/healthcare repository (Claude for Healthcare plugin, experimental and not validated for clinical use) demonstrates validation with an endpoint that creates FHIR Observations. This is its Python/FastAPI version; a TypeScript/Express version makes the same two checks.

```python
from fastapi import FastAPI
from fastapi.responses import JSONResponse

app = FastAPI()

def operation_outcome(severity: str, code: str, diagnostics: str):
    return {
        "resourceType": "OperationOutcome",
        "issue": [{"severity": severity, "code": code, "diagnostics": diagnostics}]
    }

VALID_OBS_STATUS = {"registered", "preliminary", "final", "amended",
                    "corrected", "cancelled", "entered-in-error", "unknown"}

@app.post("/Observation", status_code=201)
async def create_observation(data: dict):
    if not data.get("status"):
        return JSONResponse(status_code=422, content=operation_outcome(
            "error", "required", "Observation.status is required"
        ), media_type="application/fhir+json")

    if data["status"] not in VALID_OBS_STATUS:
        return JSONResponse(status_code=422, content=operation_outcome(
            "error", "value", f"Invalid status '{data['status']}'"
        ), media_type="application/fhir+json")
    # ... create resource
```

Suppose a client omits `status`. The first check returns 422 with an OperationOutcome, the resource that carries the error, whose issue has severity "error" and code "required". Suppose the client sends the status `finished` instead. It is not among the eight Observation statuses in `VALID_OBS_STATUS`, so the second check returns 422 with issue code "value". Both responses use the content type `application/fhir+json`.

The number 422 follows the skill's status table, which gives `422 Unprocessable Entity` to missing required fields, invalid enum values and business rule violations. `400 Bad Request` is for malformed JSON or a wrong `resourceType`, `404 Not Found` for a resource that doesn't exist, and `412 Precondition Failed` for an If-Match ETag mismatch.

The sample checks only `status`, yet the skill lists both `status` and `code` as required on an R4 Observation. Its other required fields are `status` and `class` on Encounter, `subject` on Condition, `type` on Bundle, and `status`, `intent`, `medication[x]` and `subject` on MedicationRequest. Patient and Medication have none.